Ten minutes and thirty minutes are the two clocks in Anthropic's Python agent for async tools, the Claude Messages API feature that delivers slow tool results later. Thirty minutes applies once Claude has ended its turn with work still in progress, and it should exceed your slowest tool's duration. Ten minutes applies to a single pause after Claude calls the wait tool. Claude hears about that cap from the API through `max_wait_seconds`, while your code is what actually applies it.

```python
MAX_WAIT_SECONDS = 600   # one wait; passed as max_wait_seconds
MAX_IDLE_SECONDS = 1800  # after Claude ends its turn
```

The shorter constant is `MAX_WAIT_SECONDS`, and the longer one is `MAX_IDLE_SECONDS`.